**Reading, editing and deleting Revenue Accelerator comments**

An app that works with comments on a Zoom Revenue Accelerator conversation uses the endpoints "Get conversation comments", "Edit conversation comment" and "Delete conversation's comment". The Zoom plugin in Anthropic's knowledge-work-plugins repository lists their granular OAuth scopes in `granular-scopes.md`, with a plain and an `:admin` variant for every one. In the same order as the endpoints, they are:

```
zra:read:list_conversation_comments   zra:read:list_conversation_comments:admin
zra:update:conversation_comment       zra:update:conversation_comment:admin
zra:delete:conversation_comment       zra:delete:conversation_comment:admin
```